**Where does the API key go for the RBAC Group lookup?**

I have my key in an environment variable but can't tell how to attach it when requesting an RBAC Group from the Claude API.

**Answer:** Anthropic's example for the Get RBAC Group endpoint sends the key as a bearer token, meaning an `Authorization` header whose value is the word `Bearer` followed by the key: `Authorization: Bearer $ANTHROPIC_API_KEY`. In a complete request it looks like this:

```bash
curl https://api.anthropic.com/v1/organizations/rbac_groups/$RBAC_GROUP_ID \
    -H 'anthropic-version: 2026-10-21' \
    -H "Authorization: Bearer $ANTHROPIC_API_KEY"
```

This endpoint sits with the beta organization endpoints, and the RBAC Groups API it belongs to is open only to Claude Enterprise organizations.